**Worked example: two events at one study site**

This example applies the protocol deviation guidance in Anthropic's clinical-trial-protocol skill (anthropics/healthcare on GitHub), which generates preliminary trial protocols that carry no FDA or IRB approval.

Suppose a site finds two problems. One participant was given the wrong dose, and another attended a visit outside its window at a time that was clinically acceptable.

*Classifying the first event.* The skill calls a deviation major when it affects a participant's safety, rights or welfare, or when it affects data integrity or study results. A wrong dose is one of its listed major examples, alongside enrolling someone ineligible, failing to obtain informed consent and failing to report a serious adverse event (SAE).

*Classifying the second event.* A deviation that leaves safety, rights and data integrity unaffected is minor. A clinically acceptable out-of-window visit is a listed example of this class, and a minor documentation error is the other.

*Managing the deviations.* The skill describes four management activities. Root cause analysis investigates why the wrong dose was given. Corrective action is put in place so that the error does not recur. Preventive action identifies and addresses potential deviations before they occur. Trend monitoring tracks deviation rates, which can show whether dosing errors or mistimed visits reflect a systemic issue.

*Effect on analysis.* A major deviation may exclude a participant from the per-protocol (PP) analysis population. The participant who received the wrong dose could therefore be left out of that population, although the skill's wording makes exclusion a possibility and not an automatic result.